Parity with the baseline, in a Claude cost-reduction search, means that a cheaper model and effort setting matches the eval quality of the existing setup. One repeat that scores at the baseline mean, or just under it, does not count as admissible evidence of parity. Such a score is as likely to come from a configuration below baseline as from one at baseline. In one measured migration, that reasoning led to a quality floor (the score candidates had to clear) registered above the baseline mean.